**Pilot plan: two weeks of custom tools for a release-notes agent**

*Aim.* Trial Claude Managed Agents (beta) with a self-hosted sandbox whose Python SDK worker serves custom tools, the tools that our code runs on the agent's behalf.

*Week one: a tool we write.* The worker serves a lookup function of our own. Setup reads `ANTHROPIC_ENVIRONMENT_KEY` and `ANTHROPIC_ENVIRONMENT_ID`. The key is supplied in two spots: first in `async with AsyncAnthropic(auth_token=environment_key) as client`, then as the `environment_key` argument of `EnvironmentWorker`. The worker also receives the client, `environment_id`, `workdir` and `tools`, and `await EnvironmentWorker(...).run()` starts it.

*Week two: a server we already have.* The worker's second use for custom tools is wrapping an MCP server inside our network. We will expose our internal server's tools this way, which avoids running a tunnel.

*Model candidates.* Any model we test must come from the supported set:

- The larger Opus list: `claude-opus-4-5-20251101`, `claude-opus-4-6`, `claude-opus-4-7`, `claude-opus-4-8`, `claude-opus-5`, `claude-opus-5-5`, `claude-opus-5-6`.
- Sonnet and Haiku: `claude-sonnet-4-6`, `claude-sonnet-5`, `claude-sonnet-5-5`, `claude-sonnet-5-6`, `claude-haiku-4-5-20251001`, `claude-haiku-5-5`.
- Fable and Mythos: `claude-fable-5`, `claude-fable-5-1`, `claude-fable-5-2`, `claude-mythos-preview`, `claude-mythos-5`, `claude-mythos-5-1`, `claude-mythos-5-2`.

*Cleanup.* Sessions are stateful resources, so the pilot's transcripts will persist until we delete them. Deleting them is a task on the final day. For the record, zero data retention (ZDR) does not cover Managed Agents, apart from self-hosted Managed Agents under Legacy ZDR.